The `{id}` segment of `/v1/organizations/external_keys/{id}` on Claude Platform on AWS holds the AWS KMS key ARN, URL-encoded. It identifies one customer-managed encryption key (CMEK) registration for the routes that `GetKey`, `UpdateKey`, and `DisableKey` authorize. These three, together with `RegisterKey` and `ListKeys`, are account-scoped IAM actions. A workspace ARN specified on them is without effect, so the policy statement uses `Resource: "*"`.